**`CLAUDE_CODE_GATEWAY_MODEL_DISCOVERY_TIMEOUT_MS`**

`CLAUDE_CODE_GATEWAY_MODEL_DISCOVERY_TIMEOUT_MS` sets the timeout, in milliseconds, for Claude Code's gateway model discovery request, the `/v1/models` call at startup that `CLAUDE_CODE_ENABLE_GATEWAY_MODEL_DISCOVERY` turns on. The default is `3000`. Raise it for a gateway that needs longer than three seconds to answer. Only plain digits are accepted: `0`, negative values and other spellings keep the default. Claude Code v2.1.269 or later is required. This example allows ten seconds:

```bash
export CLAUDE_CODE_GATEWAY_MODEL_DISCOVERY_TIMEOUT_MS=10000
claude
```